A repeated approval prompt for an MCP server can be a matter of spelling. When the approval entry writes the name differently from the server's exact name, Claude Code asks once more. Exact-name matching was introduced in release 2.1.323 and applies to approvals for project servers, meaning those in `.mcp.json`.